A backend engineer maintains a LlamaIndex application for a museum's catalogue and now needs it to look at photographs of exhibits. He cannot recall which module holds the image-capable class for Anthropic models or what to pass when building it.

LlamaIndex calls this class `AnthropicMultiModal`; "multi-modal" here means that it takes images along with a text prompt. The Claude Cookbook "Multi-modal" notebook of March 8, 2024 imports and creates it in two lines of Python:

```python
from llama_index.multi_modal_llms.anthropic import AnthropicMultiModal

anthropic_mm_llm = AnthropicMultiModal(max_tokens=300)
```

The import path is `llama_index.multi_modal_llms.anthropic`, and the only argument the notebook supplies is `max_tokens=300`. Beforehand, the notebook installs `llama-index-multi-modal-llms-anthropic` among other packages and sets `ANTHROPIC_API_KEY`. The engineer can then call `complete` on `anthropic_mm_llm` to describe his photographs, as the notebook does with its own sample images.